A logistics company on Claude Enterprise is building an internal records archive. Its developer notices that staff start Cowork from their phones and mention Claude in Slack, and none of that work happens on a laptop. She needs to know where those conversations can be found.

The Compliance API, whose session endpoints are available only to Claude Enterprise organizations, calls these remote sessions. A session is a single conversation with Claude. Cowork sessions started on claude.ai web or mobile run in the cloud in Anthropic-managed environments, and so do Claude Tag sessions started in Slack. Claude Tag sessions can also run on a self-hosted runner pool, and those are still remote sessions. She therefore reads both kinds of work through the remote session endpoints, starting with `GET /v1/compliance/apps/sessions/remote`.